The Capabilities page of the Claude Console holds an organization's web fetch settings. An organization admin can turn the web fetch tool off there, and from then on any Messages API request that includes the tool fails with a 400 `invalid_request_error` stating that web fetch is not enabled. While web fetch is on, the admin can use that page to set allowed or blocked domains for it.